# Code review: a launch script for Claude Code Remote Control

A developer on a Team plan wrote a script to start Remote Control, the Claude Code feature for driving a local session from a phone or browser. Their shell sets `DO_NOT_TRACK`, `DISABLE_GROWTHBOOK`, and an `ANTHROPIC_BASE_URL` that points at an LLM gateway.

```bash
unset DO_NOT_TRACK
unset DISABLE_GROWTHBOOK
claude remote-control
```

**Line 1: possibly unnecessary.** On Pro, Max, Ultra, Team, and Enterprise plans, `DO_NOT_TRACK` and `DISABLE_TELEMETRY` can stay set, provided `CLAUDE_CODE_DISABLE_FEATURE_FLAGS` and `DISABLE_GROWTHBOOK` are unset. An organization that requires Trusted Devices is the exception, and there the variable has to be unset. Claude Code v2.1.154 through v2.1.282 also reject either variable and need an update.

**Line 2: correct, but maybe incomplete.** `DISABLE_GROWTHBOOK`, `CLAUDE_CODE_DISABLE_FEATURE_FLAGS`, and `CLAUDE_CODE_DISABLE_NONESSENTIAL_TRAFFIC` trigger "Remote Control requires feature-flag evaluation". Whichever one the error names must be unset everywhere it is defined, which includes the `env` block of a `settings.json` file.

**Missing: the gateway.** Remote Control needs a direct connection to the Anthropic API. A base URL on any host other than `api.anthropic.com` yields "Remote Control is only available when using Claude via api.anthropic.com", and a claude.ai sign-in doesn't change that. With an eligible claude.ai login, unset the variable the message names, delete it from the `env` key in settings if it's there, and restart the session.

```bash
unset DISABLE_GROWTHBOOK
unset ANTHROPIC_BASE_URL
claude remote-control
```

**Outside the script's reach.** If the launch then fails with "Remote Control is disabled by your organization's policy" and the text mentions `disableRemoteControl`, remove that key from your settings files. When it sits in managed settings, ask your administrator. A new sign-in or the organization toggle has no effect on this cause.